**Getting network variables to every Claude Code background session**

An administrator or developer who wants `claude agents`, `--bg`, and `/background` sessions to use a corporate proxy, custom CA, or client certificate can't rely on `export` in a shell. Those sessions are hosted by one supervisor process that inherits only the environment of the shell that started it first. Across all background sessions and all machines, nothing except settings gets through dependably. Define the variables in managed settings or in `~/.claude/settings.json`, inside the `env` block.